**Which TypeScript release brought Claude Opus 4.5, Effort and autocompaction?**

Someone tracing when Anthropic's TypeScript SDK began to support autocompaction, Effort or Computer Use v5 will find all three in a single release from late November 2025. Advanced tool use features and the Claude Opus 4.5 model were part of the same update. The release in question was `anthropic-sdk-typescript` 0.71.0, dated 2025-11-24.